**In Anthropic's dashboard example, did Claude Code only point out the overflow problems, leaving the developer to edit the CSS?**

No, it did both the reporting and the editing. In the example dashboard refactor from Anthropic's article "Build responsive web layouts" (October 10, 2025), Claude Code first scanned `layout.css` for fixed-width styles and layout patterns that cause overflow on smaller screens. It found 3 specific issues and reported them with line numbers and recommendations.

It then updated the CSS itself. Fixed widths were replaced with responsive alternatives: `max-width`, flex basis, and `grid-template-columns` with `auto-fit`. It also added media queries for adjustments specific to particular breakpoints, the viewport widths at which a layout changes.